The Scan Triage skill of the NightVision plugin goes beyond reading scan results. It constructs curl commands for validating findings, and it suggests remediations for issues like SQL injection, XSS, SSRF and more. The NightVision plugin is listed in the Claude plugin marketplace and connects to NightVision, a DAST (Dynamic Application Security Testing) and API Discovery platform.